**Q: Am I right that a Zoom Meeting SDK bot on Linux has to be the host before it's allowed to record raw media? That would rule out most of my meetings.**

That is only one of the routes. The Zoom plugin's `meeting-sdk/linux` skill lists four ways for the bot to get raw recording permission:

1. The bot is the host or a co-host.
2. The host grants it recording permission.
3. The bot passes the `recording_token` parameter, which you obtain through the Zoom REST API operation `meetingLocalRecordingJoinToken`.
4. The bot joins with `app_privilege_token`, which carries an OBF token, one of the token types that bots use to join external meetings.

For the last route, the token goes into the join parameters:

```cpp
params.app_privilege_token = obf_token.c_str();
```